# How to approve a Connector Request through the Admin API

A Connector Request gathers the requests that an organization's current members made for one connector in the connector directory. Approving it enables the connector and approves every member who is waiting. The Connectors API is in beta and serves Claude Enterprise organizations only. Claude Platform (Claude Console) organizations and organizations with HIPAA readiness enabled cannot use it.

**1. Prepare the credentials.** Use an Admin API key with the `write:connector_requests` scope.

**2. Send the POST with no body.** Set `DIRECTORY_CONNECTOR_ID` to the ID of the listing, which starts with `mcpd_`. Leaving out the beta header produces a `404`.

```bash
curl https://api.anthropic.com/v1/organizations/connector_requests/$DIRECTORY_CONNECTOR_ID/approve \
    -X POST \
    -H 'Content-Length: 0' \
    -H 'anthropic-version: 2026-10-21' \
    -H 'anthropic-beta: ce-connectors-2026-09-16' \
    -H "Authorization: Bearer $ANTHROPIC_API_KEY"
```

**3. Read the result.** HTTP 200 carries the Connector Request object. Its `type` is `"connector_request"`, and `status` holds a value such as `"approved"`. The remaining fields are `blocked`, `connector_id`, `created_at`, `latest_requested_at`, `directory_connector`, `resolution_id`, `resolved_at` and `resolved_by`.

**4. Confirm the listing.** The nested `directory_connector` object describes what the members asked for. It contains `id`, `name`, `description`, `url`, `directory_url` and a `type` of `"directory_connector"`.

**5. Finish a partial approval.** A Connector Request Block stops members from asking for a connector, and approval removes it. If the call returns HTTP 503 with error code `block_not_removed`, the connector is already enabled and the request is already approved, but the block remains. Send the same command again, or delete the block.